"Chat and Cowork unified" is the category under which both the claude.ai admin dashboard and the Analytics API (Enterprise plan only) report chat and Cowork usage for members who have the unified Claude experience, which brings Chat and Cowork together on Enterprise plans. Those members' usage appears there instead of under Chat or Cowork. Any total of Claude Cowork spend, tokens, or messages must include this category, or the Cowork numbers will seem to drop as members move over.